**Checking a model ID before combining refusal fallback and fast speed**

A developer using `claude-sonnet-5-5` or `claude-sonnet-5-6` is on a supported model, and so is one using `claude-haiku-5-5`. Three Opus IDs qualify: `claude-opus-5`, `claude-opus-5-5` and `claude-opus-5-6`. The remaining six are `claude-fable-5`, `claude-fable-5-1`, `claude-fable-5-2`, `claude-mythos-5`, `claude-mythos-5-1` and `claude-mythos-5-2`. These twelve make up the supported model list for fallback with fast mode on Claude Platform, where a refused request is retried on another model.